**Q: How does Claude get into my Taskaid account, and can I cut it off later if I change my mind?**

Taskaid, the task-management and day-planning workspace in the Claude marketplace, signs Claude in with OAuth, an authorization method in which you grant an application access to your account. You approve the access that Claude gets. That approval is reversible: you can disconnect Claude at any time, and the place to do it is Taskaid's Settings. So if you try the connector for a week and decide you no longer want Claude searching your tasks or editing your day's plan, open Settings in Taskaid and disconnect it there.